**Looking for a DELETE route and a bulk route**

*Claude Rate Limits API: which endpoint deletes a workspace override, and can I change three groups at once?*

One Admin API endpoint handles both setting and clearing: `POST /v1/organizations/workspaces/{workspace_id}/rate_limits/{rate_limit_id}`. The path names a single rate limit group (a set of models or a category such as batch that shares limits), so three groups take three requests. The body is a `limits` array with at least one `{type, value}` entry, and every entry must name a different limiter type:

```json
{
  "limits": [
    { "type": "output_tokens_per_minute", "value": 200000 },
    { "type": "requests_per_minute", "value": null }
  ]
}
```

Here the integer sets an override and `null` clears one. Changes take effect within about an hour, and this operation is unavailable on Claude Platform on AWS.